`does not support async tools` appears in a 400 `invalid_request_error` when a Claude Messages API request uses async tools with a model that lacks support for them. A request counts as using async tools if it has the wait tool, a running result, or a late result. There are two fixes. One is switching to a model that supports async tools. The other keeps the model: each async call becomes an ordinary call with one final result, and the wait tool comes out of `tools`.